Claude Code is, by Anthropic's account, the first stop for its engineers on any development task, from bug fixes to feature development to running analysis. When an engineer rotates onto a new team or works in unfamiliar code, Claude Code helps identify which files need modification and what changes are required. Anthropic says this eliminates hours of manual navigation, along with the tedious step of copying snippets into Claude.ai for context.